**Turning one sentence about API keys into a citable block in Go**

Take the sentence "Send the API key in the Authorization header.", retrieved from a page titled "Authentication" at `https://docs.example.com/auth`. To give it to Claude through the Claude API as citable material, a Go program records the address, the title, the sentence and a citation setting. The Anthropic Go SDK gathers those four values in `anthropic.SearchResultBlockParam`, its struct for a `search_result` block.

```go
authPage := &anthropic.SearchResultBlockParam{
    Source:    "https://docs.example.com/auth",
    Title:     "Authentication",
    Content:   []anthropic.TextBlockParam{{Text: "Send the API key in the Authorization header."}},
    Citations: anthropic.CitationsConfigParam{Enabled: anthropic.Bool(true)},
}
```